`claude-lock.json` is the lockfile that the Sentry autofix quickstart for Claude Managed Agents looks for at startup. A message that it is missing or has no agent means the setup script has not run in that directory, or the lockfile was deleted. The fix is to run the script:

```bash
./agents/setup.sh
```

One caution applies when the resources from an earlier setup still exist: `ant apply` would create new ones, so the old ones should be archived in the Console.